The `config` object is the second argument to `joinSession` in the Zoom Video SDK UI Toolkit. In the examples of the Zoom plugin's `ui-toolkit/web` skill it has five fields: `videoSDKJWT`, `sessionName`, `userName`, `sessionPasscode` and `features`. The examples leave `sessionPasscode` as an empty string and set `features` to an array of six names.

```javascript
const config = {
  videoSDKJWT: "your_jwt_token",
  sessionName: "my-session",
  userName: "John Doe",
  sessionPasscode: "",
  features: ["video", "audio", "share", "chat", "users", "settings"],
};

uitoolkit.joinSession(container, config);
```